# Help desk reply: "Case review by" doesn't show My organization

**Ticket.** "I picked our Amazon S3 bucket under **Sealed Safety Data storage** in the Claude Console and saved the workspace. On the **Workspaces** page, **Case review by** isn't showing **My organization**. The app team wants to point production at this workspace today. Can they?"

**Reply.** Please ask them to wait. Here is what that field means and what to do next.

Our workspace uses Enterprise Frontier Safeguards (EFS), currently in beta, with customer-owned storage, which keeps its Sealed Safety Data in our own bucket. EFS needs Anthropic Human Review turned off, because our team is the one that reviews the workspace's Safety Cases. Saving the workspace in the Console is what turns Anthropic Human Review off, and that can take up to 2 hours. Scripts that use the Admin API behave differently: an attach alone doesn't turn it off, and they have to set `inference_data_privacy.human_review` to type `disabled`.

**Case review by**, in the workspace's side panel on the **Workspaces** page, is how you tell whether your save worked. It should read **My organization**. Since it doesn't:

1. Open the workspace on the **Data retention** page.
2. Click **Save** again. Do this even though you haven't edited anything.
3. Look at **Case review by** once more.
4. If you couldn't save, or the value is still something other than **My organization**, contact our Anthropic account team before any real traffic goes to the workspace.

Timing is a second reason to hold off. Selecting a bucket doesn't take effect right away, so it needs to be done ahead of traffic that has to be stored in the bucket. For a workspace that had no safety data bucket before, Sealed Safety Data might go to Anthropic-managed storage until an attach takes effect.